# Glossary: EFS customer-owned storage for Transcripts and Safety Cases

These terms apply to Enterprise Frontier Safeguards (EFS, in beta) on Claude Platform with an Amazon S3 bucket.

**Customer-owned storage.** A bucket in your own cloud account that holds a workspace's Sealed Safety Data. It can also hold Transcripts and Safety Cases, which always travel together to one bucket. Check that the bucket can receive them before you select it for the workspace.

**`anthropic-efs-<RoleDigest>-` roles.** Role names with this beginning mark a bucket as able to receive Transcripts and Safety Cases.

**Fixed-name roles.** Names such as `anthropic-efs-ingest`. A bucket with them can't receive Transcripts and Safety Cases; to receive them, change to a new bucket and select it under **Safety Case and Transcript storage** and **Sealed Safety Data storage**. On a bucket that has never passed **Test setup**, fixed names reveal an earlier setup file. Anthropic won't accept that bucket, and altering the roles doesn't help. Delete the storage destination and begin **Connect storage** again with a new bucket name and the dialog's file or values, using a new folder for Terraform and never applying in the earlier one. The earlier roles can be removed if no other bucket uses them, and then the unused bucket can be deleted.

**`transcripts/`.** Transcripts, written by Anthropic.

**`review-cases/`, `review-summaries/`, `review-notices/`.** Safety Case files, written by Anthropic.

**`review-responses/`.** Your team's responses, which no Anthropic role can write, change or delete. Writers need the read permissions plus `s3:PutObject` on `review-responses/*` and `kms:GenerateDataKey` on the key. They must use the bucket's default encryption, because Anthropic can't read a response under another KMS key.

**Lifecycle rules.** Rules from the setup file that expire all of these files after the number of days set for each.